Customer trust and a responsible, safe AI experience for students are the two benefits that a K-12 product manager linked to a 3x drop in the false positive rate for self-harm and mental distress signals. False positives are ordinary messages wrongly flagged as concerning. He also said that having moderation that effectively catches high-risk messages on the student platform lets him sleep better. These remarks came from Keanon O'Keefe, speaking with Anthropic about MagicSchool's Claude-powered safety layer.